**Web fetches and searches that keep loading in SDK sessions**

A web search or web fetch in progress in a Claude Code SDK session is no longer lost when an application sends a particular kind of message partway through; it carries on loading in the background. The kind of message in question is one sent with priority "now". Claude Code 2.1.287 made this improvement on October 1, 2026.